Two analysts share an office and a company gateway. When a request is blocked, Sofia's Claude Code says `Gateway refused the request` and points her to an administrator. Ben's older install only says `Please run /login`, so he signs in repeatedly and gets nowhere.

The Claude Code version explains the different wording. Before v2.1.273, a 403 on a Claude apps gateway session showed a generic message, either `Please run /login` or `Failed to authenticate`. Signing in again didn't clear the refusal then either. From v2.1.273, the message reads:

```text
Gateway refused the request · signing in again won't change this — check with your gateway administrator · API Error: 403 ...
```

If Ben is on a version before v2.1.273 and a new sign-in changes nothing, the gateway or its upstream may be refusing him with a 403, and the gateway administrator is the person to ask.